**Q: I manage Macs running Claude Desktop on third-party (3P). Before I add a key for Claude Code, where do I look to see if a policy is already there? Same place as Claude Desktop's?**

Not the same place. Claude Code's policy locations differ from Claude Desktop's, so check Claude Code's own. On macOS, Claude Code managed settings, the administrator policy for Claude Code, can come from the file `/Library/Application Support/ClaudeCode/managed-settings.json` or from a configuration profile for Claude Code. Look at both before you change anything. What you find decides your next step: a Mac with existing settings gets the key added to them, while a Mac's first settings also need `parentSettingsBehavior` set to `"merge"`.